**Got "HTTP error (status 413)" from a Claude OpenTelemetry destination. It's not one of the usual codes. Meaning?**

Any 4xx status other than 401, 403, 404, 408, or 429 likely means your endpoint refused the Claude API's delivery request, for example because of its size or format. Check what your OTLP endpoint accepts.

The API doesn't retry these failures later. One related behavior concerns compression: the API gzips its requests, and if the endpoint answers a compressed request with `400`, `406`, `415`, or `422`, it resends the same spans right away without compression. A 413 isn't in that list.